**Does the Anthropic TypeScript SDK let me manage my organization's list of allowed IP addresses? I expected add and remove methods.**

It does, through the beta IP allowlist resource `client.beta.organization.ipAllowlist`, but the methods are `retrieve` and `update`. The resource has no `add` or `remove`.

```ts
// GET /v1/organizations/ip_allowlist
client.beta.organization.ipAllowlist.retrieve({ ...params });

// POST /v1/organizations/ip_allowlist
client.beta.organization.ipAllowlist.update({ ...params });
```

Read the allowlist with `retrieve` and change it with `update`, using your Anthropic SDK `client`. Neither method takes an ID argument, only a params object, and both return `BetaIPAllowlist`. Watch the spelling: the property is `ipAllowlist`, the return type capitalizes `IP`, and the path uses `ip_allowlist`.